A sales lead at a heating and cooling contractor is reviewing two draft sentences for an email to a property manager and cannot say why one feels safer than the other.

The gotchas file of the outreach-composer skill in Anthropic's small-business plugin shows the difference with sample text. Its bad version reads:

```
We've helped dozens of property managers reduce HVAC spend by up to 30%.
```

The file asks where 30% came from and answers "Nowhere." Its good version reads:

```
Corwin & Bay went from 9 separate contracts to 1 last year, came out 14%
cheaper.
```

The second sentence names one specific sample customer and gives a concrete before and after: nine contracts became one, and the cost fell 14%. The first is a claim the sender would have to defend on the call with nothing behind it. The skill has Claude take such numbers from actual customer data.